**Q: After `mcp_set_servers`, I treat anything listed under `added` as connected and ready. One server was in `added` but clearly never connected. What happened?**

Being in `added` doesn't prove a connection. Claude Agent SDK for TypeScript 0.3.257 changed `mcp_set_servers` so that an MCP server whose connection attempt throws is also listed under `added`. Before that release, such a server appeared only under `errors`. Now it shows up in both lists, and it has a `failed` row in `mcp_status`. To decide whether a server is usable, check `errors` or look at its row in `mcp_status` instead of relying on membership in `added` alone.